**Q: Where should risk and benefit information come from in the clinical-trial-protocol skill's FDA template?**

It depends on the product's status, and the rule is the same for risks and for benefits. The FDA clinical protocol template in Anthropic's anthropics/healthcare repository says that if a package insert or device labeling from a licensed or approved product is available, that is the primary source. For an investigational product, the primary source is the Investigator's Brochure (IB). Relevant published literature can add information in either case. When the package insert, device labeling and IB cannot describe the risks or benefits, the discussion is drawn from published literature, which should be included and referenced appropriately.